`environment_id` and `resource_arn` are both ARN fields in a Claude Managed Agents session object on Amazon Bedrock (beta), and they identify different things. `environment_id` is the ARN of the sandbox where the session's built-in tools run. `resource_arn` is the ARN of the session itself, not of an IAM role. It never changes, holds up to 512 characters, and is null for a session that was created without one.